A code execution tool, such as a bash tool or a language-specific REPL, lets Claude write code that expresses tool calls and the logic between them. Claude then decides which results to pass through, filter or pipe into the next call, and only the output of code execution reaches its context window. Anthropic's April 2026 agent harness article argues that this moves the orchestration decision from the harness (the software scaffolding around the model) to the model. It adds that since code is a general way to orchestrate actions, a strong coding model is also a strong general agent.